**Advice to retry, contact the admin, or sign out**

A suggestion to sign out and back in appears in some Claude for M365 authentication errors because a fresh sign-in, for example through Microsoft Entra ID or Google, can deliver a new token or key. Alongside it come instructions to retry and to contact the administrator, though Claude for Outlook can swap the retry instruction for a sentence on the models Outlook needs. This follow-up text belongs to the 401 error shown on LLM gateway, Foundry, and Vertex AI with `gcp_base_url` connections.